**Q: After upgrading `@anthropic-ai/claude-agent-sdk`, my comparison against `"file_unchanged"` on Read results fails to compile. Can I just delete it?**

It depends on where your results come from. TypeScript Agent SDK v0.3.317 removed `"file_unchanged"` from `FileReadOutput`, the `Read` tool's result type, so code that checks for it stops compiling.

Match the fix to the Claude Code version that produced your Read results. If they come only from Claude Code v2.1.317 or later, delete the check. If any come from an earlier version, keep handling the case: declare the removed type yourself and cast the Read call's `tool_use_result`. Saved results count here, so results you stored from a version before v2.1.317 call for the second fix.